Turning on Desktop in Organization settings > Claude Code is the step an Owner takes to let members use the Code tab of Claude Desktop in a Claude Enterprise organization with the HIPAA configuration applied. Until then, members cannot run Claude Code there. The organization's Business Associate Agreement (BAA) with Anthropic covers Claude Code in the Code tab, so members can process protected health information (PHI) in it once it is on.